**Q: I've run teams for years, and I'm wary of tools that only add noise. What's the long-term payoff of having AI requests visible to everyone?**

The visible work accumulates. In multiplayer AI, where a team's humans and AI agents work in one shared space, things like meeting-decision summaries and calendar updates can be seen by all of them. Claude Academy's course "Building effective human-agent teams" explains that, over time, this becomes knowledge the team can build on. It also allows both humans and agents to work proactively in service of a common goal. With single-player AI, where each person uses AI alone, the same information can easily end up siloed with one individual, out of reach of teammates and their agents.